**`resume` and `continue` on the bundled binary**

`resume` and `continue` were improved in version 0.3.321 of the Claude Agent SDK for TypeScript, for sessions that run on the bundled Claude Code binary. The `initialize` request is read during boot. As a result, start-up work is less likely to run before the app's hooks are registered. The change lowers the likelihood and is not a guarantee of ordering.